**I doubt that telling Claude to play a role in the system prompt changes anything for financial analysis. Isn't it just decoration?**

The evaluation set of the July 2024 Claude Cookbook guide "Retrieval augmented generation" says otherwise. One of its reference answers states that giving Claude a role through a system prompt produces a more detailed, structured and actionable financial analysis than prompting Claude without a specific role. In the guide's recorded run, the Claude 3.5 Sonnet judge accepted an answer from Claude 3 Haiku that made the same comparison and added concrete examples of the improvement, such as flagging CAC concerns and providing strategic recommendations. The observation dates from July 2024 and the Claude 3 era of models.